**Claude Science plugin spend and the December 18, 2026 cutoff**

The Claude Science plugin has a date boundary for spend attribution. Plugin use before December 18, 2026 counts as Chat or Cowork spend, not as Claude Science spend. This is one of the exceptions to the rule that, once Claude uses a plugin tool or skill in a chat, the rest of that reply counts as Claude Science spend.